**Q: I'm new to product counsel work and I keep hearing about launches too late. What does the launch-radar agent in claude-for-legal actually do?**

`launch-radar` is a Claude Managed Agent template in Anthropic's anthropics/claude-for-legal repository, matched to the product-legal plugin. It watches a product roadmap or launch tracker (Jira, Linear, Asana) for launches that need legal review. The instruction sent to its session, called a steering event, sets how many weeks ahead to look:

```
Scan tracker for launches in next <N> weeks
```

It has three leaf workers, which are the subagents that do the individual steps: tracker-reader, risk-classifier and memo-writer. Only memo-writer can use `Write`. The template has to be adapted to your own systems before it will work.